**Confirming that an approval went through**

After a client approves a member's pending spend limit increase on the Claude API, success shows up as HTTP 200 and a body containing `"status": "approved"`. The same body identifies the request with `id`, `actor`, `created_at` and `period`, records the outcome in `resolution`, `resolved_at` and `resolved_by`, and describes the limit in `spend_limit` and `spend_summary`. The Approve Spend Limit Increase Request endpoint labels this object `"type": "spend_limit_increase_request"`.